An animal shelter's adoption chat crashes on one declined message and then, because the developer added a second attempt to "get the reason this time," crashes again. The code expects every refusal from the Claude API to arrive with a label and a short explanation.

That expectation doesn't hold. A refusal that maps to no named category has `null` in both `category` and `explanation`. Sending the request again won't fill them in, since a retry doesn't change those values.

The dependable field is `stop_reason`. The chat should branch on whether it equals `refusal` and then display wording written by the shelter, such as "We couldn't answer that one, so please ask a volunteer." Code that reads `category` or `explanation` has to accept `null`.